**Reading text and scores from a search result**

To see which report chunks matched a question and how closely, unpack each result into two values: a document and its cosine distance. The chunk text is read from `doc["content"]`, and the slice `[0:200]` limits the printout to its opening 200 characters. Results in this (doc, distance) shape come from the `search` method of `VectorIndex`, the custom Python class that stores embeddings in the Retrieval-Augmented Generation (RAG) example of Claude Academy's "Claude with Amazon Bedrock" course.

```python
for doc, distance in results:
    print(distance, "\n", doc["content"][0:200], "\n")
```